# Design note: what editing and deleting do in a Claude Tag thread

Claude Tag carries out its work in a Slack conversation through a session, and each session has a transcript. Removing text from Slack has different effects depending on whose message it is and where it sits.

| Action in Slack | Effect |
|---|---|
| You edit your message | Claude receives a new update and may or may not act on it; work in progress isn't undone |
| You delete a reply | Claude never learns of the deletion |
| You delete the thread's first message | Claude stops working in that thread, and the session closes |
| Claude deletes its own message | The message is permanently gone from Slack but stays in the session's transcript |

**Your messages.** Claude has already read what you sent, so changing or removing it doesn't retract it. To withdraw an instruction, write a new reply such as "ignore that, do X instead". A fresh thread gives you a clean session.

**Claude's messages.** Claude's ability to delete is narrow in two ways. It covers only messages that the conversation's current session posted, which rules out your messages, other people's messages, and anything Claude posted before that session started. It also requires an explicit request from someone in the conversation, made in the thread where the message appears:

```
@Claude delete that reply
```

If the message that Claude deletes began a thread that has replies, Slack keeps those replies.